# Troubleshooting: a Claude Skills request fails or returns no file

These entries cover Claude Skills (beta `skills-2025-10-02`) called through the Anthropic Python SDK in Jupyter, as set up in the October 2025 Claude Cookbook introduction to Skills with `claude-sonnet-4-6` as the default model. Skills such as `xlsx`, `pptx` and `pdf` are named in a request's `container` parameter.

## `ValueError: ANTHROPIC_API_KEY not found`

The notebook loads its key from a `.env` file in its parent directory. Confirm that the file exists there and that it sets `ANTHROPIC_API_KEY=sk-ant-api03-...`. After creating or editing `.env`, restart the Jupyter kernel.

## `TypeError: Messages.create() got an unexpected keyword argument 'container'`

The call went to the regular `client.messages.create()`, which has no support for `container`. Switch to `client.beta.messages.create()` and pass the `betas` list:

```python
betas=["code-execution-2025-08-25", "files-api-2025-04-14", "skills-2025-10-02"]
```

## `BadRequestError: Skills beta requires the code_execution tool to be included in the request.`

The request sent the Skills beta but left out the code execution tool, which is mandatory whenever Skills are used. Add it:

```python
tools=[{"type": "code_execution_20250825", "name": "code_execution"}]
```

## The response contains no files

The call returned, yet no file ID can be extracted from it, and the notebook prints `❌ No files found in response`. Work through four checks:

1. Look at the request and confirm that the code execution tool is included.
2. Inspect the response content to verify that the skill was loaded.
3. Reread the prompt and make sure that the task really requires creating a file.
4. Search the response text for error messages.

Printing the text blocks of the returned `response` helps with the last check:

```python
for content in response.content:
    if content.type == "text":
        print(content.text)
```